**MDM says the Claude Desktop .pkg installed successfully on every Mac. Am I done?**

Not necessarily. A success report doesn't prove that the package replaced the app. When the `.pkg` is older than the Claude Desktop already on a Mac, macOS keeps the existing app as it is and still reports the install as successful. In a third-party (3P) deployment where you're rolling out the `.pkg` of 7.37095.0 or later to end administrator prompts for standard users, such a Mac keeps its earlier install despite the good status. The check that counts comes before deployment: confirm that the package version is at least as new as the app on each Mac.